A health journalist hears that a drug with promising early results is moving into a much larger trial. She wants to explain to readers what that trial is meant to settle.

The clinical trial protocol template in Anthropic's anthropics/healthcare repository, an asset of the clinical-trial-protocol skill, quotes the federal regulation 21 CFR 312.21 on this point. Phase 3 studies are "expanded controlled and uncontrolled trials." They are performed after preliminary evidence suggesting the drug's effectiveness has been obtained.

Their purpose, per the regulation, is to gather the additional information about effectiveness and safety needed to evaluate the drug's overall benefit-risk relationship and to provide an adequate basis for physician labeling. They usually include from several hundred to several thousand subjects, whereas Phase 2 studies usually involve no more than several hundred.